**`fork_session` (Claude Agent SDK for Python)**

`fork_session` is a `bool` field of `ClaudeAgentOptions` that defaults to `False`. It changes what happens when you pass `resume`, the option that takes the ID of a session to pick up again. With `fork_session=True`, the resumed conversation forks to a new session ID instead of continuing the original session.

```python
from claude_agent_sdk import ClaudeAgentOptions

options = ClaudeAgentOptions(
    resume=existing_session_id,
    fork_session=True,
)
```